Terraform creates the Google Cloud Storage bucket for Enterprise Frontier Safeguards (EFS) customer-owned storage, a beta feature that keeps Sealed Safety Data in your own cloud account. This holds for both setup methods. With the Claude Console method, you create the bucket with Terraform and then connect it in the Console. With the Admin API method, you register the bucket before running the Terraform file and activate it afterward. An Organization Admin obtains that file from the Claude Console.